One setting in your environment can supply the same Developer API key to both the Claude CLI and code built on a Claude SDK, because both read it from one variable: `ANTHROPIC_API_KEY`. Once that variable is set, Python code needs only `client = Anthropic()`. A service that fetches its key from a secrets manager at startup can hand the value to the Python client explicitly with the `api_key` argument:

```python
client = Anthropic(api_key=key_from_your_secrets_manager)
```